A rail operator's Java codebase includes a Gradle module that has Claude write delay announcements and a Maven module that answers lost-property questions. Operations staff want each Claude request to show up in their monitoring, and the developers need to know which dependency version to declare.

The Anthropic Java SDK can emit an OpenTelemetry span for each request it sends. To set up that tracing, the `anthropic-java` dependency should be at least version 3.27.0. A build file that already declares an older version gets updated, and one that lacks the SDK gets it added.

Gradle:

```kotlin
implementation("com.anthropic:anthropic-java:3.27.0")
```

Maven:

```xml
<dependency>
    <groupId>com.anthropic</groupId>
    <artifactId>anthropic-java</artifactId>
    <version>3.27.0</version>
</dependency>
```

Each module then registers a tracer provider, the OpenTelemetry object that creates spans and passes them to an exporter, ahead of the first call that should be traced.